# Review notes: a pull request where PR Steward never started

Jon asked a reviewer why PR Steward, the Claude Code feature that works on GitHub pull requests, wasn't on his pull request on github.com. The pull request was a draft, and he also had a cloud session with auto-fix on watching it.

**His description:**

```
Split the parser into two modules.

<!-- claude-pr-steward-disable -->
```

**His comment, which got a 👀 reaction:**

```
Tests are red again, can you look? @claude steward
```

**Note 1, on the description.** The `<!-- claude-pr-steward-disable -->` marker makes PR Steward skip this pull request. Take the line out before you comment again, since the order is removal first and command second.

**Note 2, on the comment.** You got the 👀 reaction, yet no `claude-pr-steward-watching` label came after it. With that pattern, check placement first: the command has to open a top-level comment, and yours comes at the end of a sentence. Correct placement won't be enough here, because the other causes in these notes still apply.

**Note 3, on the draft state.** PR Steward doesn't start on drafts. Mark this one ready for review, or see **Include your draft PRs** if you want it to work on your drafts.

**Note 4, on the cloud session.** When another Claude session in the same Claude organization is already watching a pull request, PR Steward stays out. Turn auto-fix off in your cloud session.

**After those changes, post this as a new top-level comment:**

```
@claude steward
```